**A new thread on the fallback model**

Moving to the fallback model is the second way to rebuild a Claude API message thread (beta) after server-side fallback answers. In the create request, copy the `model` from the `fallback_message` entry of `usage.iterations` into `model`, omit `fallbacks`, and choose parameters that this model accepts. The API stores the thread right away, and the thread remains on that model. Be careful with values carried over from your first request. The fallback attempt might have used settings other than yours, so the API might reject them.